**Q: I'm typing my helpers for the Zoom Video SDK for Web. I assume `attachVideo` and `detachVideo` both resolve to one `VideoPlayer`. Correct?**

Only for the first. On the Stream object (the SDK's media object, obtained from `getMediaStream()` after joining), `attachVideo(userId, quality, element?)` attaches a user's video to the DOM and returns `Promise<VideoPlayer>`. Its counterpart, `detachVideo(userId, element?)`, detaches the video and returns `Promise<VideoPlayer | VideoPlayer[]>`, so your types must allow for either a single player or an array. The API reference in the partner-built Zoom plugin also shows that only `attachVideo` takes a quality argument, and that `element` is optional in both.

```typescript
const player = await stream.attachVideo(userId, VideoQuality.Video_360P);
const detached = await stream.detachVideo(userId); // VideoPlayer | VideoPlayer[]
```